`web_fetch_20260318` is the latest version of the web fetch tool, which lets Claude retrieve webpages and PDF documents through the Claude API. It accepts both of the tool's version-gated parameters. The first is `use_cache`, which controls whether cached content may be returned and needs `web_fetch_20260309` or later. The second is `response_inclusion`, which controls how fetch result blocks appear in the response and needs `web_fetch_20260318` or later. On Microsoft Foundry, deployments hosted on Azure support only `web_fetch_20250910`, so neither parameter is available there.